Groups in a remote coding bootcamp sometimes get stuck and need to call the instructor over. The teaching assistant who builds the bootcamp's Windows client wants a button for this, and she wants it to send nothing when the instructor is already with the group.

The Zoom Windows Meeting SDK gives participants in a breakout room the method `RequestForHelp()` on `IBOAttendee`, the Attendee role's interface. It asks the host for help and returns a bool. A second method, `IsHostInThisBO()`, tells whether the host is already in the room. The Zoom plugin's breakout rooms example sends the request only when that check is false; otherwise it reports that the host is present and returns.

```cpp
void RequestHelpFromHost(IBOAttendee* attendee) {
    if (!attendee) return;
    if (attendee->IsHostInThisBO()) {
        std::cout << "[BO] Host is already in this room" << std::endl;
        return;
    }
    bool success = attendee->RequestForHelp();
    std::cout << "[BO] Help request: " << (success ? "sent" : "FAILED") << std::endl;
}
```